Marisol builds small sensor gadgets in her garage and has reached the stage where breadboards no longer hold up. She wants a proper printed circuit board (PCB), and she would like AI help placing the parts and running the copper traces between them.

The Claude marketplace lists a plugin for this kind of work, called EasyGerber. Its page, at claude.com/marketplace/plugins/easygerber, describes it as "AI PCB design, layout, and routing." Those three terms cover the stages Marisol is facing: designing the board, arranging the components on it, and routing the connections that join them.

To get it, Marisol opens that marketplace page and selects "Add to Claude," a link that opens in a new tab. EasyGerber can then be added to Claude for her board project.